**One tool integration for seven platforms**

A vendor that ships to customers on several clouds wants a tool integration with the widest reach. Developer-defined tools run with every Claude model on the Claude API, Amazon Bedrock, Amazon Bedrock (bedrock-runtime), Claude Platform on AWS, Microsoft Foundry, and both the Anthropic managed and Google managed forms of Claude Models on Google Cloud, provided the integration uses the Messages API. Choosing Managed Agents narrows the listed platforms to the Claude API, Claude Platform on AWS, Amazon Bedrock and the Anthropic managed Google Cloud offering.